**One codebase, several clouds: which way of using uploaded files is portable?**

*Our product ships to customers on different Claude platforms. Some features call the model directly and one runs as an agent. What's the common ground?*

The common ground is the Messages API. The Files API, which stores an upload and returns a reusable `file_id`, works with Messages requests on all four platforms it supports: the Claude API, Claude Platform on AWS, Claude Models on Google Cloud (Anthropic managed), and Microsoft Foundry (hosted on Anthropic).

Your agent feature has narrower coverage if it uses Managed Agents. Files API use with Managed Agents is listed for the Claude API, AWS and Google Cloud platforms only, and not for Microsoft Foundry. Wherever one of these combinations is listed, it is available on all models.